**The `budget` field of a Managed Agents deployment**

`budget` is a top-level field in the example `BetaManagedAgentsDeployment` object returned by Unpause Deployment, a beta Claude API endpoint. There it has the type `"limit"` and a `max_list_cost` object with an amount and a currency:

```json
"budget": {
  "max_list_cost": {
    "amount": "2500",
    "currency": "USD"
  },
  "type": "limit"
}
```

The `amount` is a string counted in cents, so `"2500"` means $25.